The only developer at a regional charity inherited a volunteer-scheduling app written in Vuetify 3. The board has given her two weeks to move it to version 4, and she wants to know what will break before she changes a line.

Vuetify MCP, the official hosted Model Context Protocol server for the Vuetify ecosystem, includes v3→v4 upgrade guidance, and its Claude marketplace listing names migrating a v3 project as a reason to use it. Two tools serve upgrades:

```
get_upgrade_guide
get_v4_breaking_changes
```

With the server connected at https://mcp.vuetifyjs.com/mcp, her agent can call `get_v4_breaking_changes` for the breaking changes in v4 and `get_upgrade_guide` for the upgrade guide. The access is live, so the migration plan rests on current Vuetify material and not on training-cutoff guesses.